Why did an outdated name go through? A weather-data startup's sync script normally fails on a stale GitHub name, yet one night it succeeded.

The script calls Update Bundle Repositories in the Claude Tag API (beta, Claude Enterprise organizations only). It sets the repositories of a Bundle, the set of instructions and access attached to Slack channels. Former names are usually refused. If another repository or GitHub organization took the name, and you're allowed to add it, the API accepts it when:

* The renamed repository's current name is in the request too.
* The list changed after the rename, so the Bundle stores the new name.
* The repository was renamed twice without a stored-name update between, and you send the middle name.
* The repository was deleted or transferred.
* The entry is `owner/*` and another connected GitHub organization took the name.

An accepted name grants access to whatever now holds it.